Public benchmarks make up many of the tests in Anthropic's Claude Platform guide to optimizing for cost and intelligence, and being public means models might have seen the tasks during training. That exposure can raise scores and can change costs. The effect is not necessarily uniform: it can differ in size from one model to another and from one setting to another, which bears on any comparison between them.